`agent.subagent_stream` is a Claude for M365 OpenTelemetry span, SpanKind `CLIENT`, emitted once per model request made by the visual check of a slide or document, by a PowerPoint slide worker (which builds slides under `delegate_slides`), or by the check behind Word's `explain_edits` tool. A request that completes carries `model`, `input_tokens` and `output_tokens`. The tool determines whether `max_tokens`, `cache_read_tokens`, `cache_creation_tokens` or `stop_reason` also appear. On failure, `error.name` gives the exception class name. Custom collectors for these spans are available to Claude Enterprise organizations and direct-provider deployments.